**An approved step at the wrong moment**

Imagine two refunds that both have approvals on record in a Claude API application with async tools. Text planted in a tool's output can't make the application pay a third, unapproved refund, since the code check blocks it. That text may, however, influence which of the two Claude picks or the time at which it acts, and the same goes for values on a kept list. Source labels on third-party text, escaped angle brackets and general distrust of tool output reduce this remaining risk, though some of it stays.